Priya builds mobile apps and has found a repeatable bug in Claude Code. The in-product route is closed: typing `/feedback` returns a message that the command is disabled by her organization's policy. She has the session transcript and a failing source file open and is ready to paste them somewhere.

The way to report a bug while `/feedback` is disabled in Claude Code is to open an issue on GitHub at https://github.com/anthropics/claude-code/issues. The full form of the message points to that address itself.

Anyone can read the issues there, so Priya has to leave out code, transcripts, and anything else confidential. She describes the behavior in her own words and posts the issue without the transcript or the file from her project.